**Why to test Claude stream resumption on realistic questions**

Before relying on resume code, a developer should try it with questions like those real users send; a networking app, for instance, would interrupt and resume replies about load balancers. The point of the test is to read the joined reply and see whether any wording appears twice. Occasional phrase repetition can occur when Claude 4.6 and later models continue an interrupted Messages API text stream from saved text.